`*.example.com` is not a valid entry in `allowed_domains` or `blocked_domains`, the host filters of the Claude Managed Agents `web_search` and `web_fetch` tools. No wildcard is needed, because a listed domain covers itself and its subdomains. The entry below matches `example.com`, `docs.example.com` and `www.example.com`. Matching runs downward only: an entry of `docs.example.com` leaves out the parent `example.com` and the sibling `api.example.com`.

```json
{
  "type": "web_fetch",
  "name": "web_fetch",
  "enabled": true,
  "allowed_domains": ["example.com"]
}
```